**Claude Security access token activity types**

`claude_security_access_token_created` and `claude_security_access_token_revoked` are activity types returned by the Compliance API endpoint `GET /v1/compliance/activities`. The first records a user creating a personal access token for the Claude Security API. The second records a user revoking one of their own personal access tokens for that API. The revocation record is incomplete: some revocations are not recorded, such as those made outside Claude Security.